A language-learning app uses Claude to give feedback on student essays. Its developer wrote scoring criteria that read well, ran them over hundreds of test essays, and looked only at the average. Weeks later, someone notices that the top marks went to long, flattering feedback that corrected nothing.

The piece at fault is the eval's grader, the check or judge model that scores each output, along with its rubric of criteria. A rubric that looks sensible in the abstract can turn out to reward the wrong thing, and the only way to catch that is to look at what it actually does.

The fix is a pilot. The developer runs the grader on a handful of cases, such as five essays, and reads each grade alongside the output that earned it before trusting the grader on the full set.